**Q: What does the token request from Anthropic look like on the wire for a Managed Agents grant? JSON body with client credentials?**

Neither. A workload authorization grant for Claude Managed Agents (beta) arrives as a form-encoded POST with no client ID or secret. The grant, a short-lived JWT identifying the agent, is in `assertion`. The `resource` value comes from your protected resource metadata, and `scope` might be missing. The line breaks in this body are only for readability:

```http
POST /token HTTP/1.1
Host: auth.example.com
Content-Type: application/x-www-form-urlencoded

grant_type=urn%3Aietf%3Aparams%3Aoauth%3Agrant-type%3Ajwt-bearer
&assertion=eyJhbGciOiJFUzI1NiIs...
&resource=https%3A%2F%2Fmcp.example.com%2Fmcp
&scope=tickets%3Aread
```

Decoded, `grant_type` is `urn:ietf:params:oauth:grant-type:jwt-bearer`. Make sure your handler copes with a request that has no `scope`.